A hiring lead at a utility company struggles to attract developers to an application written in an outdated language that runs slowly and rarely gets fixes. She asks what replacing it would actually gain.

Anthropic's Code Modernization Playbook calls this change technology stack modernization: outdated languages and frameworks give way to modern alternatives that support current development practices and attract top talent. On speed, the playbook credits modern runtime environments with garbage collection, just-in-time compilation and hardware optimization that it says legacy systems cannot match. On security, it says vulnerabilities decrease significantly with actively maintained technologies, because these receive regular updates and patches. It lists developer productivity alongside performance and security as an immediate benefit of new technologies.